Two services at a parking-permit office start reporting 404 from the Claude API in the same week. The letter drafter has not changed its model setting in a long time. The appeals sorter was just moved to a new HTTP helper that assembles URLs differently.

Each symptom fits a separate cause of 404 Not Found (`not_found_error`). A request that names a retired model ID fails this way, which is the first thing to check for the untouched drafter. A request sent to an invalid API endpoint also fails this way, which makes the sorter's rebuilt URL the suspect.

For the drafter, call `GET /v1/models` to see the models that the organization can use, and switch to an exact ID from the models documentation or an alias like `claude-opus-5-6`. For the sorter, correct the endpoint path. Neither 404 is retryable as sent.